**I'm new to Zoom development and I'd like a quick check page that users see before they reach the parts of my app that need sign-in. I heard Zoom's Probe SDK works for that because it has no login step of its own. Is that true?**

That matches the guidance in the probe-sdk skill reference of the partner-built Zoom plugin for Claude (GitHub repository anthropics/knowledge-work-plugins). It says: "Because no OAuth credentials are required, Probe SDK is suitable as a lightweight preflight page before auth-sensitive flows." A preflight page is a check that runs first, and auth-sensitive flows are the steps that depend on authentication. Since the SDK's core diagnostics need no OAuth credentials, the page can run ahead of those steps.